**Q: My test suite asserts that every memory tool failure starts with "Error:", and the case for viewing a missing file breaks it. Did I copy the string wrong?**

Your copy is probably right and the assertion is too broad. In the Claude API memory tool, `view` shows a file or a directory, and its recommended message for a nonexistent one has no prefix:

```text
The path {path} does not exist. Please provide a valid path.
```

The missing-path strings of `str_replace`, `insert`, `delete` and `rename` do start with "Error:". To check for failures uniformly, test the `is_error` field, which your handler sets to `true` on the tool result when returning an error. The first `view` of `/memories` on an empty store is a separate case and is not an error.